**Protocol version failures in MCP requests**

Two version problems produce two different server responses in the Model Context Protocol (MCP) 2026-07-28. Over the HTTP transport, a disagreement between the `MCP-Protocol-Version` header and the version in the request's `_meta` metadata obliges the server to answer `400 Bad Request`. A request for a version the server does not support obliges it to answer with an `UnsupportedProtocolVersionError`. Both are MUST-level rules, and both concern the required `_meta` key in which a request declares its version, `"io.modelcontextprotocol/protocolVersion"`.